**Setting up and training `scvi.external.RESOLVI`**

`scvi.external.RESOLVI` is the class for resolVI, the scvi-tools spatial gene expression model. The scvi-tools skill in Anthropic's bio-research plugin registers the data with the `counts` layer and with `labels_key="predicted_celltype"`, which holds initial cell type predictions. It creates the model with `semisupervised=True`, the setting that uses those labels, and trains with `max_epochs=50`.

```python
scvi.external.RESOLVI.setup_anndata(
    adata,
    labels_key="predicted_celltype",  # Initial cell type predictions
    layer="counts"
)

model = scvi.external.RESOLVI(adata, semisupervised=True)

model.train(max_epochs=50)
```